**Q: I've got an Admin API key for our organization, so I figure that's enough to see which workspaces a federation rule has in the Claude API. Right?**

No. The Claude API's List Federation Rule Workspaces endpoint does not accept Admin API keys. It requires an OAuth access token with the `org:admin` scope, which comes either from running `ant auth login --scope org:admin` or from a workload identity federation rule.

Once you hold that token, the call is a GET request with the rule's ID filled in for `federation_rule_id`:

```
GET /v1/organizations/federation_rules/{federation_rule_id}/workspaces
```

This is the same path that the Add Federation Rule Workspace endpoint uses. The HTTP method tells them apart: GET lists the workspaces and POST adds one.